**Worked example: stopping a Message Batch on Google Cloud (Anthropic managed)**

A developer submits a Message Batch, a group of requests to Claude handled through the Message Batches API, and then notices a typo in the prompt template. Processing has not ended, so she calls the beta Cancel a Message Batch endpoint. Her access runs through Google Cloud (Anthropic managed), where the URL carries the project and workspace and a gcloud access token serves as the bearer credential:

```bash
curl https://claude.googleapis.com/v1/projects/$ANTHROPIC_GOOGLE_CLOUD_PROJECT/locations/global/workspaces/$ANTHROPIC_GOOGLE_CLOUD_WORKSPACE_ID/invoke/v1/messages/batches/$MESSAGE_BATCH_ID/cancel \
    -X POST \
    -H 'Content-Length: 0' \
    -H 'anthropic-version: 2026-10-21' \
    -H "Authorization: Bearer $(gcloud auth application-default print-access-token)"
```

The POST has no body, which `Content-Length: 0` declares. The location segment is `global`, and the usual `/v1/messages/batches/...` path follows `/invoke`.

What the endpoint returns is a `BetaMessageBatch` object. Its example 200 response has ten fields:

- `id`, with a value such as `msgbatch_013Zva2CMHLNnXjNJJKqJ2EF`
- `type`, set to `"message_batch"`
- `processing_status`
- `request_counts`
- `results_url`
- the timestamps `created_at`, `cancel_initiated_at`, `ended_at`, `expires_at` and `archived_at`

She does not assume that all work has stopped. The batch enters the `canceling` state, and in-progress requests that are non-interruptible may still be completed before the cancellation is finalized. To plan a corrected batch, she reads `canceled` inside `request_counts` for the number of canceled requests, then checks the individual results within the batch to see which ones they were.